**How much Claude sees once apps are connected**

Hannah, a piano teacher, would like Claude to go through one conversation about a recital and write up the schedule. Before installing anything, she wants to know what linking her texts and notes actually opens up.

Each connection that a user enables expands what Claude can access and where it can do work, so adding "Read and Send iMessages" and "Read and Write Apple Notes" to Claude for Desktop on her Mac does widen Claude's reach. Control stays with Hannah, however. Claude only reads conversations that she allows it to read, and it only saves to apps that she has connected when she grants permission.

In practice, she installs the two extensions, points Claude to the recital thread, allows it to read that conversation, and grants permission for saving the schedule to Apple Notes.